**Two-breakpoint prompt caching in a multi-turn agent**

Two-breakpoint prompt caching puts one cache breakpoint on the system prompt and a second on the latest message. Anthropic toggled only these breakpoints for Claude Sonnet 5 at default effort on the 114 tau2-bench retail tasks, three runs each way. Cost per task fell 72%, from $0.223 to $0.062 USD. Pass rate read 79.2% uncached and 76.0% cached, and no cached run outscored an uncached one. The gap still fell inside run-to-run spread, too small to measure at that sample size.